A service that trusts requests from your network is at risk if its port is allowed on a self-hosted Claude Managed Agents server, since anyone who can save an agent or start a session can direct MCP requests to any path there. Such ports must never be allowed. Setup of workload authorization grants (beta) therefore needs two confirmations ahead of allowing hosts, one from the authorization server's owner and one from the MCP server's owner. Without both, the standard procedure doesn't apply.